An agent session on Claude Managed Agents may pause with `stop_reason: budget_reached` after spending slightly more than its limit, because the pause comes at the cap or a fraction beyond it. The spend being compared is the session's list cost, metered across running time, web searches, and tokens. Work continues once the limit is raised. That limit is the session budget, a dollar cap whose amount is given in cents: a $5 cap is entered as "500".